# Troubleshooting: a Claude Tag credential update was refused

**Symptom.** A call to the Claude API's beta Update Bundle Credential endpoint, which edits a secret that a Claude Tag Bundle holds for an outside service, returns an error status.

**What was saved?** Nothing, if a field was refused. The body can contain `allowed_hosts`, `auth`, `display_name` and `path_prefixes`, and a refusal of one field prevents all of them from being stored. The corrected request must include every change again. Fields that you never sent are unaffected.

**Where is the reason?** Read `error.details.error_code` in the response body. The endpoint's own codes fall under three statuses.

HTTP 400:
- `bundle_attachment_not_supported`
- `bundle_on_call`
- `cmek_not_ruled_out`
- `cmek_operation_unsupported`
- `credential_auth_required`
- `credential_host_not_allowed`
- `credential_host_restricted`
- `credential_limit_exceeded`
- `credential_read_only`

HTTP 403:
- `api_key_scope_missing`
- `claude_tag_writes_not_enabled`
- `compliance_configuration_restricted`
- `organization_level_scoped_api_key_required`
- `remote_sessions_not_enabled`

HTTP 409:
- `credential_already_exists`
- `credential_host_in_use`
- `slack_channel_set_up_settings_conflict`

**The error is not on these lists.** Like any method of the Claude API, this one can also return the general HTTP errors.

**Is the API the right place for this edit?** Look at the credential object's `read_only` field. When it is true, the credential is changed in claude.ai, so make the edit there. A credential with `"read_only": false` is not subject to that rule.